Developers working in Microsoft Foundry, on Google Cloud or in Amazon Bedrock can reach the same Anthropic model through the Claude offerings there, named Claude in Microsoft Foundry, Claude on Google Cloud and Claude in Amazon Bedrock. Two further routes exist, Claude Platform on AWS and the Claude API. All five provide access to Claude Opus 5.